**If our security server blocks someone's prompt to Claude, does that get recorded anywhere our compliance people can find it?**

It does. Every denial made through inference hooks lands in the compliance Activity Feed. Inference hooks are the beta feature that Anthropic announced for Enterprise organizations on August 5, 2026. They hold each governed prompt in claude.ai, Cowork, and Claude Code until the organization's AI security server returns an allow or deny verdict. Whenever that server answers with a deny, the denial appears in the Activity Feed. Anthropic's wording was "every denial lands in the compliance Activity Feed."